A data analyst scripting survey summaries with the `ant` CLI activated her usual profile, yet the tool authenticates with her Google credentials. One variable beginning `ANTHROPIC_GOOGLE_CLOUD_` remains in her shell from an earlier project.

That variable belongs to the settings for Claude Models on Google Cloud (Anthropic managed). There are three settings: the project, the workspace ID and the location. They are given with `--google-cloud-*` flags or `ANTHROPIC_GOOGLE_CLOUD_*` variables, and `ant` uses them when any one is set. The CLI then gets its credential from Google Application Default Credentials.

In the CLI's credential order, these settings rank after the Workload Identity Federation environment variables and before the active profile, the one resolved from `<config_dir>/active_config`. A single leftover variable thus outranks her activated profile. She unsets it to return to that profile, or keeps it when she wants Claude Models on Google Cloud.